**When Claude needs a decision in a Cowork project**

A pending question doesn't halt everything in a Cowork project: whatever is independent of your reply continues while Claude waits. You can respond in the chat or pick one of the offered options, and whichever response comes first is the one that counts. Claude presents such a choice as a card in the project, in organizations that run Claude Desktop with their own model provider and have the project coordinator turned on.